**Which GrowthBook MCP tools handle feature flags?**

Six tools in the GrowthBook MCP Server concern feature flags: `create_feature_flag`, `create_force_rule`, `get_feature_flags`, `list_feature_keys`, `get_stale_feature_flags` and `generate_flag_types`. The server, listed in the Claude marketplace as the Growthbook plugin, connects AI assistants to GrowthBook, an open source feature flagging and experimentation platform. Going by their names, the six cover creating flags and force rules, retrieving flags, listing feature keys, getting stale flags and generating flag types. One of the listing's sample requests to Claude is in this area: "Create a feature flag called `new-checkout` that defaults to `false`".